If the wording on the Verification Portal's EFS card says nothing about customers, an admin preparing to offer Enterprise Frontier Safeguards (EFS) to customers on Claude Platform shouldn't accept the terms yet. The portal asks a question first, and the company can't reverse its answer by itself afterward. Should the needed choice be absent, setup pauses while the company asks its Anthropic account team. The choice to make at that prompt is **Customer use**.